**`features`: the scope of an EFS approval**

`features`, nested in the `programs.efs` object of a Claude Platform user profile, states what a customer's Enterprise Frontier Safeguards (EFS) approval covers. It has four keys, and each key holds an object whose `status` is `active` or `inactive`. An approved profile's `programs.efs` value looks like this:

```json
{
  "status": "active",
  "features": {
    "data_retention_exemption": { "status": "active" },
    "cmek": { "status": "active" },
    "storage": { "status": "active" },
    "human_review_exemption": { "status": "active" }
  }
}
```

The outer `status` is the customer's overall EFS status, separate from the four inner ones.